Azure Key Vault can hold the key for Claude's customer-managed encryption keys (CMEK), and this works with both Claude Platform and Claude Enterprise. Part of the work happens in Azure: you create a key in your own vault and give Anthropic access to it. The rest happens in Claude, where you add the key and put it to use. The person who adds the key in Claude needs three values from the Azure side: the vault URI, the key name, and the tenant ID.